Permissions were the first suspect when an esports tournament platform couldn't save its bracket-admin agent with a newer Claude model. The developer verified that the server could read the list of models from AWS, and the save still ended in `model is not supported`.

On a self-hosted Claude Managed Agents server with `inference.provider` set to `bedrock`, a second cause produces that error: Amazon Bedrock lists the model under another ID. Agents name models by their Claude API IDs and the server translates them, so a model listed under an unexpected ID may not be found. One example is a model that has no inference profile whose ID starts with the server's `model_id_prefix`.

The fix is to map the model ID in the server's settings so that the server reaches the ID Bedrock uses. The developer restarts the servers after the change and saves the agent again.